Calibration is the final step of the Practice Articulation Workbook, an exercise in Claude Academy's "AI Fluency for Creative Work" course. By this point you have described your creative practice and converted the descriptions into explicit standards. To calibrate, you test those standards against one of your older pieces. The goal is to make sure that the standards can actually tell adequate work from excellent work.